A pasted request for quote and some file exports are enough to run the Claude for Manufacturing quoting chain, with each missing piece labelled as missing. The inquiry and its drawings may come in as a PDF, XLSX, DOCX, image, email body or STEP file. Connections add sources but are optional: Microsoft 365, NetSuite or Infor M3, and Autodesk Fusion, whose desktop app must be open with the connector to supply the design step and CAM hours. The skill built this way, with no required connector, is `rfq-to-quote`.